Dev, an IT administrator, keeps an inventory of everything his team's AI assistants can call. A colleague wants to add a memory plugin, and Dev needs the exact names of its operations for his records.

The Claude marketplace listing for Vertiso Memory, a memory layer for AI agents that exposes its tools over the MCP protocol, names 14 tools:

- `archive_memory`
- `forget`
- `get_memory`
- `goodbye`
- `handoff`
- `handoff_resume`
- `hello`
- `list_recent`
- `recall`
- `remember`
- `search`
- `unarchive_memory`
- `update_memory`
- `whoami`

The listing explains several of them. `remember` captures a durable fact, `recall` does hybrid search with synthesized answers, `search` does a ranked hybrid record lookup, and `get_memory` inspects specific memories. It counts `hello` and `handoff` among the session tools that let work continue across sessions and devices. Dev can copy all 14 names into his inventory as written.